`RemoteTrigger` is the Claude Code tool, typed in the TypeScript Agent SDK, that manages cloud scheduled tasks and backs the `/schedule` command. Cloud scheduled tasks, formerly called routines, are scheduled and triggered Claude Code runs hosted in the cloud. The tool is available only in a session authenticated with a claude.ai account whose plan has cloud scheduled tasks enabled. It is absent when the organization's `allow_remote_sessions` policy is off. On Claude Code v2.1.227 or later, it is also absent when an Owner has turned off scheduled tasks for the organization.